**Q: My MCP task is blocked on two questions for the client. Can I put just the first one in the poll response and reveal the second later?**

Not when both are outstanding. SEP-2663, the MCP Tasks Extension proposal created 2026-04-27, covers this case: when a `tasks/get` response has status `input_required`, it includes an `inputRequests` field, and that field MUST contain all outstanding server-to-client requests that need to be fulfilled before the task can proceed. The field itself is defined by Multi Round-Trip Requests (SEP-2322).

```ts
export interface InputRequiredTask extends Task {
  status: "input_required";
  inputRequests: InputRequests;
}
```

Two pending questions therefore appear as two entries, each under its own key, and the client answers them with `tasks/update`. The proposal has Final status as a historical record, so the current MCP specification governs wherever the two differ.